An upgrade of a Claude client library to its October 21, 2026 release changed two things at once: which API version it sends when left to its default, and parts of the library itself, through breaking changes unrelated to the API version. The releases were 13.0.0 for C#, 3.0.0 for Java, 2.0.0 for Go, Python, Ruby and the `ant` CLI, and 1.0.0 for PHP and TypeScript. The default they all adopted was Claude API version `2026-10-21`, released that day.